**Pixel positions for some fields, PDF positions for the rest. How do I convert?**

Scale each pixel value by the ratio of PDF size to image size. The Hybrid Approach in the FORMS.md guide of the anthropics/skills pdf skill, which combines structure extraction with visual estimation on non-fillable forms, says visually estimated fields must be converted from image coordinates to PDF coordinates with these formulas:

```
pdf_x = image_x * (pdf_width / image_width)
pdf_y = image_y * (pdf_height / image_height)
```

Take a page with `pdf_width` 612 and `pdf_height` 792, rendered as an image 1700 pixels wide and 2200 pixels high. Both ratios are 0.36, so the pixel position (255, 175) becomes (91.8, 63). Fields from structure extraction already use PDF coordinates.